When Claude Opus 5.5 asks a meeting-room booking bot to reserve a space, the bot's Python code lowercases the room name and converts the time format. It does so in the dictionary that later goes back to the Claude API as history. The diagnosis on the next request reads `tool_use_rewritten`, kind `blocks_modified`.

Preserved thinking verifies each replayed `thinking` block against an unchanged conversation prefix, and an old `tool_use.input` that was re-encoded or normalized counts as a change. Input normalizers and `to_dict` calls on tool calls are the usual places to look. The bot should echo `tool_use.input` exactly as received and clean up only a copy, which it uses for execution:

```python
import copy

args = copy.deepcopy(tool_use_block["input"])
args["room"] = args["room"].lower()
result = book_room(args)   # the app's own function
# tool_use_block is replayed untouched
```